**Speaker notes: the closing slide of an internal talk on Claude Opus 5**

*Slide shows three links.*

Start with the question that came up twice in rehearsal: why do we write `claude-opus-5` for the Claude API but `anthropic.claude-opus-5` for Amazon Bedrock? Say that Claude Opus 5 has a model ID listed for each platform. For the general rules on how model IDs, aliases and pinned snapshots work, send people to the first link, "Model IDs and versioning": https://platform.claude.com/docs/en/about-claude/models/model-ids-and-versions.

Expect someone to ask whether that page says how long the model lasts. Draw the line clearly. "How does this identifier work?" goes to "Model IDs and versioning". "What is this model's lifecycle status, and what retirement commitment does it have?" goes to the second link, "Model deprecations": https://platform.claude.com/docs/en/about-claude/model-deprecations. Mention that Claude Opus 5 is a legacy model and that Claude Opus 5.6 is the current Opus.

Move to the third link, https://www.anthropic.com/claude-opus-5-system-card. Anyone curious about the deployment decisions for Claude Opus 5 will find them in this system card, next to the model's safety evaluations.

Point out the domain on screen. The system card is hosted on www.anthropic.com, unlike the other two links. People mix it up with the Claude Opus 5 system prompt, which is a separate item listed in the Claude Platform release notes on platform.claude.com and which shows the prompt used on claude.ai and the Claude apps. Take questions after that.